**Q: I'm used to `ant beta:agents update --agent-id ... --version N`. With my agent now defined in a file, do I still run that to switch its model?**

No need. For a Claude Managed Agents agent that the Anthropic CLI's `ant apply` manages (`ant` 2.18.0 or later), edit the file and apply again. Change `model` in the YAML frontmatter of `agents/summarizer.md`, or rewrite the Markdown body that serves as the system prompt, then run this from the directory holding `claude-lock.json`:

```sh
ant apply
```

With no arguments, it reconciles every file that the lock file tracks. The agent gets a new version, and whatever references it is updated in the same run. `ant beta:agents update` remains for one-off provisioning, where you track the IDs yourself.